**Does managing my own skill require `managed-agents-2026-04-01`?**

It does not. A developer who creates agents in Claude Managed Agents with `managed-agents-2026-04-01` might expect every skill-related request to need that value too, or some skills-specific beta header. Managing the definition of a custom skill (one your organization builds) happens on a different surface that is out of beta and is called with no beta header at all: the Skills API. Keep `managed-agents-2026-04-01` for the agent creation step.